Two different version numbers, `2.4.0` and `2.3.10`, turned up in one local Flutter package archive. The higher number came from the name of the archive file, while the lower one was referenced in the changelog content and in `pubspec.yaml`. This discrepancy was logged under the heading "Version metadata mismatch in package archive" in the Video SDK Flutter troubleshooting notes of the partner-built Zoom plugin for Claude, part of the anthropics/knowledge-work-plugins repository.